An admin at a sports-statistics company that uses Claude Platform on AWS wants to allow a data partner's Claude key inside an agent's sandbox, having heard that other teams can approve outside organizations.

That feature, the trusted organizations list in Claude Managed Agents (beta), lets another organization's API keys and access tokens work in your sandboxes. It isn't available when the session's organization, the one that runs the session, meets any of these conditions:

- HIPAA readiness is turned on.
- It is on Claude Platform on AWS.
- It is on Claude Models on Google Cloud (Anthropic managed).
- It belongs to a K-12 school or district.

The second condition applies here, so the calls have to move out of the `limited` sandbox. A narrow custom tool run by the company's application suits results the agent needs mid-session, while its own machines, CI or servers suit ordinary background calls.